Agent configurations are how Claude Managed Agents records the setup that a session runs. One configuration holds five things: the model, the system prompt, the tools, the MCP servers and the skills. A configuration is reusable, so more than one session can run it, and it is also versioned. The Console agent builder, a visual interface in the Claude Console, is a place to create agents, configure them and test them.